**Session data that vanishes from Redis, or never stops growing**

Redis can lose Claude Agent SDK session transcripts without any warning when it evicts keys. It can also accumulate them without limit, since the TypeScript reference Redis `SessionStore` adapter stores entries in unbounded lists. The growth is handled, where a TTL is needed, by subclassing the adapter and calling `EXPIRE`. The silent loss is handled by giving the adapter a dedicated DB or by setting `maxmemory-policy noeviction`.